**Does Anthropic's Zoom plugin have anything for everyday REST API problems, beyond a list of error codes?**

Yes. The Zoom plugin, kept at `partner-built/zoom-plugin` in Anthropic's knowledge-work-plugins GitHub repository, includes a REST API troubleshooting file named `common-issues.md`. It deals with three topics: pagination, token expiry and scopes, and webhooks. The file sits at `skills/rest-api/troubleshooting/common-issues.md` inside the plugin.

It is written as a complement to `common-errors.md`, which is the file that covers HTTP codes and Zoom error codes. If you have a specific code in hand, that companion file is the one to open. The closing list in `common-issues.md` points to `common-errors.md` again and also to `token-scope-playbook.md`.